**Tenant admin portal versus organization admin portal in Claude for Government**

The tenant admin portal serves the people responsible for an agency's entire Claude for Government deployment, across all of its organizations. It has a counterpart, the organization admin portal, which is meant for someone who looks after just one organization. In that second portal, the owners of each organization manage their own organization's users, seats, and settings.